Seeing the agent's replies in a terminal takes four steps in a Python program for Claude Managed Agents (beta). The program opens the stream with `with client.beta.sessions.events.stream(session_id) as stream:`, and only then sends the first `user.message`. It loops with `for event in stream:` and branches with `match event.type:`. In the branch for agent text, it filters the blocks:

```python
for block in event.content:
    if block.type == "text":
        print(block.text)
```

The event type that this branch matches is `agent.message`.